**`messages` retention for async tool calls**

The `messages` array has two retention rules for async tools on the Claude API, depending on the call's state. While the call is running, the call itself and every one of its results remain in `messages`. After the call has ended, the requirement narrows to the call and its first result, and it lasts as long as any later result of that call is still present in `messages`.